**Prompting as a recommended replacement**

Prompting means guiding a model's behavior through the instructions it is given. On the Claude API, it is what Anthropic recommends in place of `temperature`, `top_p` and `top_k`, three request parameters removed in API version `2026-10-21`. The recommendation has two halves: omit the parameters, then use the prompt to shape how Claude responds. No substitute field is named. Leaving the parameters in returns a 400 error on that version, and on earlier versions when a non-default value goes to Claude 4.7 and later models or Claude Mythos Preview.